# How to Update a Profile with /product-legal:customize

The product-legal (Product Counsel) plugin in Anthropic's claude-for-legal repository stores a product counsel profile in a config file. Its customize skill edits that profile. Type the command and, as its argument, give a section name or describe the change you want:

```
/product-legal:customize [section name, or describe what you want to change]
```

The skill's description also says to use it when a user says "change my [thing]", "update my profile", "edit my framework", "retune my calibration" or "customize".

The skill instructs Claude to work through six steps.

1. **Read the config.** Claude is to read two files:

```
~/.claude/plugins/config/claude-for-legal/product-legal/CLAUDE.md
~/.claude/plugins/config/claude-for-legal/company-profile.md
```

   If the first file is missing or still holds `[PLACEHOLDER]` values, Claude is to tell you to run `/product-legal:cold-start-interview` first, since customize adjusts a profile you already have.
2. **Show the map.** The profile appears in groups, with a one-line summary of each current value.
3. **Ask what to change.** You pick a section or explain the change in your own words.
4. **Make the change.** Claude is to display the current value, ask for the new one, explain the downstream effects and get your confirmation. Writing to the config comes last.
5. **Route shared changes.** Edits to the shared profile go to `company-profile.md`.
6. **Close.** Claude is to note that your next output will reflect the change and that you can run the command again anytime.

The skill directs Claude to take one change at a time and not to re-ask the whole interview.